Wen added six repositories to automated review on Monday, left the settings untouched, and by Friday noticed that developers who push small commits all day were getting a fresh review each time. Spend was climbing faster than she had planned.

The cause is the starting value. In Claude Code Review, a repository added from the admin page begins with **Review runs** set to **After every push**, the setting that runs the most reviews and multiplies cost by the number of pushes. **Review runs** belongs to each repository, so Wen changes it repository by repository. **Once after PR creation** reviews a pull request when it is opened, reopened, or marked ready for review, and **Manual (@claude review)** runs no reviews on open or push.